**`claude-opus-4-7` as the fallback ID in Claude for Outlook**

`claude-opus-4-7` is the model ID that Claude for Outlook usually sends each message to when it has no accepted model ID to offer. This happens on Foundry direct, a direct connection to a Microsoft Foundry resource, and on LLM gateways with `gateway_api_format: anthropic`. If the gateway or resource serves Claude Opus 4.7 under that ID, messages work even though the model menu is absent. If it refuses the ID, the error in the chat pane depends on the HTTP status returned.